**We're moving an agent onto message threads. It currently relies on compaction on demand. Will that carry over, and does the platform matter?**

Compaction on demand is not available with message threads (beta). What a thread can use is compaction at a token threshold, where the API writes the summary once the conversation reaches that size. A thread accepts one form of the `compact_20260112` edit for this, on three platforms: the Claude API, Claude Platform on AWS, and Claude in Microsoft Foundry.

If you need to choose the moment yourself, or you run threads on another supported platform, write the summary in your code. Send it as a normal message in a new create request with `system` and `tools`, which works everywhere threads do.